OpenLens, a plugin in the Claude marketplace that measures how brands appear in AI-generated answers, can be connected to Claude to check a brand's visibility on several AI platforms. Its listing names seven of them: ChatGPT, Perplexity, Google AI, Gemini, Grok, Claude, and DeepSeek. Claude therefore has two roles here, as the assistant that OpenLens connects to and as one of the platforms being checked.